Over-verification on Claude Opus 5 is the excess checking that results when a prompt orders verification that the model would have done anyway. Claude Opus 5 checks its own work unprompted. Lines such as "include a final verification step for any non-trivial task" or "use a subagent to verify" therefore cause wasted tokens, and they should be removed. Legacy scaffolding in the harness (the code that runs the agent) has the same effect when it adds separate verification steps. Taking these out lowers token use with no loss in quality.